# Troubleshooting Guide: Connections and Remote Sessions in Claude Code

Remote Control links a running Claude Code session to other clients, such as a phone or claude.ai/code. Each entry below pairs a situation with the behavior introduced in version 2.1.229 or 2.1.232.

**The network dropped briefly.** Version 2.1.232 made Remote Control keep trying to reconnect for about 30 minutes after a network blip.

**A conversation was resumed, but Remote Control did not follow.** This is intended as of 2.1.232. Resuming no longer silently takes Remote Control away from another Claude Code on the same machine that still has it. The changelog's instruction is to run `/remote-control` there to move it.

**You want the last Remote Control session back.** Use the command documented in 2.1.229:

```bash
claude remote-control --continue
```

**It is unclear which sessions are connected.** The `ListAgents` tool, as changed in 2.1.229, shows `offline` for disconnected Remote Control sessions and `cloud` for your cloud sessions.

**You need to message another session.** Type `@` and the session's name in the prompt, a feature of 2.1.232, and Claude contacts it directly through `SendMessage`. A bare name that exactly matches one live session is delivered to without the earlier step of confirming with a ref.

**Gateway streams disconnect during long thinking pauses.** Release 2.1.229 added SSE (server-sent events) keepalive pings to gateway streaming responses, which prevent idle-timeout disconnects on Vertex and Bedrock upstreams.

**A self-hosted runner is being started on Windows.** Pass an explicit `--base-dir`. Version 2.1.229 made it required, as Windows has no default checkout directory.